**Test & launch step of the developer portal**

The Test & launch step of the Claude Connectors Directory developer portal asks the author to confirm they've run every tool on the MCP server themselves, either through MCP Inspector or as a custom connector in Claude. Credentials must not be put in the portal. If the listing goes to Verified review, a reviewer asks for test access by email.